Building a new eval for a Claude app, verifying one that someone brings along, and making a last check ahead of the first full paid pass all use the same tool. While building, its items act as construction requirements for the runner, the grader and the case set. It asks about task design, harness design, metrics hygiene and grader design, and whether the eval is able to detect the change being pursued. That tool is the eval health checklist.